**No open deal matches the call I want logged. Does crm-autopilot just make one?**

It shouldn't. The rule in Anthropic's `crm-autopilot` skill (small-business plugin) is blunt: "Ask. Never create a deal on behalf of the owner." When Claude can't resolve a matching open deal, it is to ask which existing deal the call belongs to, or whether to skip logging for now. In the skill's good example, Claude reports finding no open deal for Sarah Lin at Acme, then offers two options, "Acme Q2 Expansion (closed-won Feb)" and "Acme Renewal 2027 (open)", plus the choice to skip. The bad example creates "Acme — new opportunity", leaving two Acme deals and an owner unsure which is real.